Decommissioning an MCP tunnel on Claude Platform (research preview) is a three-step procedure that also removes all stored credentials:

1. Stop the tunnel stack.
2. Archive the tunnel from the **MCP tunnels** list in the Claude Console.
3. Remove the stored credentials.

The commands for the first and third steps depend on whether the deployment uses Helm or Docker Compose. Claude Enterprise has its own steps for removing a tunnel.